**Code review: Claude Opus 4.5 to Claude Opus 5.6 on Google Cloud (Google managed)**

The pull request moves a service on Claude Models on Google Cloud (Google managed) to a new model. Its only change is this line:

```diff
- claude-opus-4-5
+ claude-opus-5-6
```

**Comment 1: the ID is right.** `claude-opus-5-6` is the ID here, just as on the Anthropic managed Google Cloud offering, the Claude API, Claude Platform on AWS and Microsoft Foundry. Don't append a date or look for an alias, because this fixed ID has neither.

**Comment 2 (blocking): endpoint.** The service calls a regional endpoint. On the Google managed offering those don't serve Claude Opus 5.6. Switch to a global or a multi-region endpoint, as code from Opus 4.6 or Opus 4.1 would also have to.

**Comment 3 (blocking): request settings.** The description says the service sets a thinking budget, sets `temperature`, and prefills the final assistant turn. Claude Opus 5.6 rejects thinking budgets, sampling parameters and prefill, so all three must go. Thinking will always be on.

**Comment 4: cost estimate.** The description assumes unchanged token counts. Claude Opus 5.6 is cheaper per token than Opus 4.5, but the same text can take more tokens.

**Comment 5: sibling services.** The one on an Opus model older than Claude Opus 4.1 should use the Opus 4.1 checklist. The one on a Sonnet model before Claude Sonnet 5 needs the Claude Sonnet migration guide first.